**A portable Sonnet choice, and one version to watch**

Portability is the goal when an app may run on Claude Models on Google Cloud (Google managed) or on either Microsoft Foundry host. For adaptive thinking over the Messages API, where Claude fits its reasoning length to each request, three Sonnet versions reach all three: Claude Sonnet 5, Claude Sonnet 5.5, and Claude Sonnet 5.6. A fourth is listed for Google managed and Microsoft Foundry (hosted on Anthropic) but not for Microsoft Foundry (hosted on Azure). That exception is Claude Sonnet 4.6.